Claude Haiku 5.5 subagents made orchestrated runs much cheaper on Anthropic's internal defect-search benchmark (Claude Managed Agents), but scores were far lower than with Claude Sonnet 5.5 subagents. Mean F1 and cost per run were 0.677 and $47 under a Claude Opus 5.5 orchestrator, 0.687 and $88 under Claude Fable 5.1, and 0.716 and $85 under Claude Fable 5.2. The same orchestrators with Claude Sonnet 5.5 subagents scored 0.825 to 0.833 for $139 to $172. Claude Haiku 5.5 alone scored 0.577 for $25.